**Most of what we send to Claude is source code and German support tickets. Our token budget was built with `tiktoken`. Should I be worried?**

Yes, your inputs are the ones where the error is largest. `tiktoken` is OpenAI's tokenizer, not Claude's, so it measures text with the wrong ruler. On typical text it undercounts Claude tokens by about 15-20%, and on code or non-English input it undercounts by much more. The error runs in the risky direction: your budget says the prompts are smaller than they are for Claude.

Rebuild the budget with the Claude API's `count_tokens` endpoint (`POST /v1/messages/count_tokens`). Run representative code files and German tickets through it, and pass the model ID you use for inference, because the counts are model-specific.